On a recipe assistant's chat screen, a cook reads "stir in the butt butter and simmer". The front-end developer, Priyanka, traces it to her recovery code. After a Claude Messages API stream is interrupted, her app drops the last word of the saved text, asks Claude to continue, and appends the new text below what is already displayed.

Dropping the word changed the saved copy, but the word is still on the user's screen. Claude may continue with that same word or pick a different one, so appending can leave a duplicate or a stray fragment.

The fix is to redraw. Once the saved text and the resumed text are joined into one reply, the app replaces the on-screen text with that joined reply instead of adding to it. This way of resuming covers text only and works on Claude 4.6 and later models.